A Create Bundle Credential request, the beta Claude API call that adds a secret for an outside service to a Claude Tag Bundle, can be sent again after a timeout or a 5xx error. If the first attempt already stored the credential, the repeated `POST /v1/organizations/claude_tag/bundles/{bundle_id}/credentials` returns HTTP 409.